**How is code execution metered when there's no web tool in the request? I'm building a cost model and need the unit.**

The unit is execution time. If a Claude API request uses the code execution tool without `web_search_20260209` or `web_fetch_20260209` (or later versions), that time is tracked separately from token usage, so model it as its own line next to input and output tokens.

Build in the floor as well: execution time has a minimum of 5 minutes, so a command that completes in seconds is still subject to that minimum. Each organization gets 1,550 free hours per month, and usage beyond that costs $0.05 USD per hour, per container.